`NobodyHardDeletesSlabVersions` is a statement in the bucket policy of the CloudFormation template that sets up a customer-held Amazon S3 bucket for Anthropic's Enterprise Frontier Safeguards (EFS). It denies `s3:DeleteObjectVersion` to every principal for objects under `slab/` and `safeguards-data/slab/`. Lifecycle rules are unaffected and still remove versions there. Anyone who wants to empty the bucket has to remove this statement first.

```yaml
- Sid: NobodyHardDeletesSlabVersions
  Effect: Deny
  Principal: "*"
  Action: s3:DeleteObjectVersion
  Resource:
    - Fn::Sub: "${RetentionBucket.Arn}/slab/*"
    - Fn::Sub: "${RetentionBucket.Arn}/safeguards-data/slab/*"
```